`Client::from_env()` and `ClientBuilder::from_env()` are the two routes to a Claude API client in the Anthropic Rust SDK (beta). The first hands back a client right away, after a `?`. The second begins a chain of configuration calls that ends in `.build()?`, and it suits settings made in code:

```rust
// Direct
let client = Client::from_env()?;

// Configured in code
let client = ClientBuilder::from_env()
    .api_key("my-anthropic-api-key")
    .build()?;
```